**Can the password be pulled out of a pasted Zoom invite link automatically too?**

Yes, if the link carries a `pwd=` parameter. The invite-link helper in the Zoom Meeting SDK Web skill, from the partner-built Zoom plugin in Anthropic's knowledge-work-plugins repository, runs in an `input` listener on the meeting number field. It tests the pasted text against the regex `/pwd=([\d,\w]+)/` and, when that matches, writes the captured value into the element whose id is `password`.

```javascript
document.getElementById('meeting_number').addEventListener('input', (e) => {
  // Auto-extract password from invite link
  const pwdMatch = e.target.value.match(/pwd=([\d,\w]+)/);
  if (pwdMatch) {
    document.getElementById('password').value = pwdMatch[1];
  }
});
```

When the text has no `pwd=` match, the `if` block is skipped and the password field keeps its current value.